**Testing enforcement without affecting live conversations**

To measure how edited history affects reasoning on a Claude model with preserved thinking, such as Claude Haiku 5.5, a team can replay conversations with enforcement turned on for those replays only. Live traffic is unaffected because the opt-in travels with each individual Claude API request. Moving that opt-in into production code before the edits are fixed has an immediate effect: all broken conversations whose requests include it begin dropping thinking blocks or returning errors together. The opt-in is the field whose values are `drop_block` and `error`.